**Q: Now that we've upgraded from Claude Team to Enterprise, I'd like different departments to have different permissions and budgets. What's available, and who can set it up?**

What you're describing is role-based permissions on Enterprise plans. Once your organization has migrated from a Team plan to an Enterprise plan, three things can be configured: custom roles, groups, and group spend limits. The setup is done by someone holding the Owner or Primary Owner role, so if you have neither, ask a person who does. Anthropic's Help Center walks through the configuration in the article "Set up role-based permissions on Enterprise plans."